Checking Claude settings against Anthropic's recommended security controls, without altering any of them, is the work of one page in claude.ai. Nothing gets switched on, tightened or corrected by the comparison; the page describes the settings it finds. To reach it, open Organization settings and look in the sidebar for Security posture. The label changes after the click, because the page itself is headed Security Center.